**Labeling a Managed Agents workflow run and listing its phases**

An interface that displays a workflow run (agent-started background work in the beta Claude Managed Agents API) needs a label and an outline of its stages. The label is always a string, because the server assigns a `name` where the agent's own is not used, but the run's `description` may be `null`. The outline follows the order in the agent's plan and may have no entries. Each entry offers an `id`, a `name` and a nullable `description`. This outline is the `phases` array, delivered with the label on the `workflow_run.created` event.